**Q: I put `example.com` in `allowed_hosts` for my Managed Agents environment, figuring that covers the whole site. Why is `docs.example.com` treated as not allowed?**

A bare entry doesn't extend to subdomains. In Claude Managed Agents, each `allowed_hosts` entry matches a single exact host, and the only exception is an entry that starts with `*.`. That leaves `docs.example.com` outside this list:

```json
["example.com"]
```

Naming the host directly resolves it:

```json
["example.com", "docs.example.com"]
```

This matters in a cloud environment with `limited` networking. There, `web_fetch` returns `url_not_allowed` for an unmatched host, and session creation fails with a 400 error if an enabled web tool lists `docs.example.com` in `allowed_domains` while `allowed_hosts` doesn't match it.